**Token endpoint** is normally built from two parts: the tunnel hostname of the authorization server's route and the path copied unchanged from the server's metadata, as in `https://auth.abc123.tunnel.anthropic.com/oauth/token`. The field is part of **Tunnel OAuth configuration**, the Claude Enterprise setting that holds OAuth URLs on an MCP tunnel connector. The token and registration fields accept one alternative: a public `https://` URL that Claude can reach, with the same scheme, host, and port as **Authorization endpoint**. The limit exists because Claude sends the token exchange and client credentials to these URLs.